A law school clinic that wants a dated history of every call, email, text, letter, in-person meeting and voicemail with a client can keep one record per case that only ever grows. Entries in that record note which way the communication went, the medium it used, what was said in summary and which action items came out of it. The skill that maintains this append-only record is `/client-comms-log`, part of the Claude for Law School Clinics plugin (legal-clinic) in Anthropic's anthropics/claude-for-legal repository on GitHub.